The tool runner in the Anthropic Python SDK, created with the beta method `client.beta.messages.tool_runner`, works in iterations, and every iteration sends an API request. When the response includes a call to one of the tools it was given, the runner calls that tool. The result goes back to the model in the next iteration.

```python
runner = client.beta.messages.tool_runner(
    max_tokens=1024,
    model="claude-opus-5-6",
    tools=[get_weather],  # a function decorated with @beta_tool
    messages=[{"role": "user", "content": "What is the weather in SF?"}],
)
for message in runner:  # one API request per iteration
    print(message)
```